Two jobs share one Claude API account at a veterinary clinic software company. One answers pet owners' appointment questions in seconds, and the other condenses years of old visit notes with no deadline. The team wonders whether both deserve the same treatment.

Service tiers on the Claude API let an application balance availability, performance and predictable costs, although the feature is marked legacy. Anthropic offers three:

- **Standard** is the default, meant for both piloting and scaling everyday use cases. It fits the appointment chat.
- **Batch** is best for asynchronous workflows that can wait or that benefit from being outside normal capacity. It fits the notes backlog.
- **Priority Tier** is available only to organizations with an existing capacity commitment, and commitments are no longer available for purchase.

With no commitment in place, the clinic company chooses between Standard and Batch for each job.